**A coworker switched Enforce verdicts off last week. Our server has been healthy since, so Inference hooks should have resumed automatically, right?**

No, enforcement is still off unless someone has turned it back on. Automatic recovery in Inference hooks (Claude Enterprise) covers only circuit breaker trips, where enforcement stops because of sustained webhook failures attributable to your AI security server. A deliberate switch-off is treated differently. When someone turns **Enforce verdicts** off themselves, enforcement stays off until it is turned back on, however healthy the server is. While it's off, your server is never contacted and nothing is inspected. An **Owner** or **Primary owner** needs to open the Inference hooks settings page and turn **Enforce verdicts** on.